**The birding app's tool that never ran**

A birdwatching app turns field notes such as "two herons by the weir at dawn" into database rows. The developer's trick was a dummy tool called `record_sighting`. Nothing ever executed it. He compelled the call and read its input as JSON:

```json
{"tool_choice": {"type": "tool", "name": "record_sighting"}}
```

His new Claude model doesn't support forced tool use, so the Claude API returns a 400 `invalid_request_error`: `tool_choice: type "tool" and "any" are not supported for this model.` Switching to `any` fails the same way, because these models accept only `auto` (the default) and `none`.

The goal was a response in a fixed JSON shape, and the feature for that is structured outputs. On models that reject the `any` and `tool` types, he should replace the forced call with `tool_choice` `auto` and use structured outputs to shape the response itself.